**Coming from other languages, I expected add-on packages for extras like cloud clients or mocks. How does Anthropic's Rust library organize those?**

The Anthropic Rust SDK (beta) keeps its optional parts in the `anthropic` crate, behind Cargo features. One command pattern turns any of them on:

```bash
cargo add anthropic --features <feature>
```

Replace `<feature>` with the name you need. `admin` adds the Admin API. `bedrock`, `aws`, `vertex`, `google-cloud` and `foundry` add clients for cloud platforms. `opentelemetry-0_33` adds OpenTelemetry spans, and `test-util` adds a mock client for tests. There is also `schemars` for JSON schemas derived from your types, used with structured outputs, and `native-tls` for the system's TLS library in place of rustls. The reference at https://docs.rs/anthropic lists the other features.